A developer who wants to reach Claude API resources from a shell, without writing application code, has a dedicated tool for the job. Each resource in the API maps to a subcommand that can be typed in a terminal or run from CI. That tool is the Anthropic CLI, and the name of its executable is `ant`.